Devon runs a brokerage and has heard that Claude can act inside the system where his agents keep their leads. His office manager, who has no login for that system, asks whether she can try it too.

The plugin in question is the BoldTrail plugin in the Claude marketplace. According to its listing, it is for real estate agents, team leads and brokers who use BoldTrail, so Devon, his team leads and his agents are the intended users. The office manager's question turns on one requirement: a BoldTrail account is required. Each user signs in with their own BoldTrail account, and the plugin connects Claude to that account. Without a BoldTrail account, the office manager has nothing to sign in with and cannot use the plugin.